Lucas maintains a Node command-line tool for his game studio's build team. It collects a yes or no when the agent wants to change files, and his first draft returns a bare `true` or `false`.

The TypeScript Claude Agent SDK expects an object from the `canUseTool` callback, with a `behavior` field. Returning `{ behavior: "allow", updatedInput: input }` lets the tool execute with the original input, or with a modified one if Lucas passes that as `updatedInput`. Returning `{ behavior: "deny", message: "User denied this action" }` means the tool doesn't execute and Claude sees the message.

```typescript
canUseTool: async (toolName, input) => {
  const response = await prompt("Allow this action? (y/n): ");
  if (response.toLowerCase() === "y") {
    return { behavior: "allow", updatedInput: input };
  } else {
    return { behavior: "deny", message: "User denied this action" };
  }
}
```

The callback goes in the `options` of `query`, and `prompt` is Lucas's own helper for reading terminal input.